Bedtime stories in a children's reading app appear all at once after a long blank pause. To hide the wait, the developer splits each story into five short requests and displays the pieces one after another, which leaves awkward seams in the plot.

Streaming in the Claude API is the better fit, since the app can handle one response as it arrives. Streaming works through defined event types, so the client code has to recognize those events and act on each one. The developer can learn them at `https://platform.claude.com/docs/en/build-with-claude/streaming.md`, which documents the event types alongside SDK examples and best practices. A sensible order is to read the event types first, start from an SDK example, then check the result against the best practices. The page returns Markdown when fetched:

```bash
curl https://platform.claude.com/docs/en/build-with-claude/streaming.md
```